**Moving Claude Code's OpenTelemetry export into the console**

Before an admin removes `CLAUDE_CODE_ENABLE_TELEMETRY` and the `OTEL_` variables from Claude Code managed settings, two questions need answers: does the OpenTelemetry collector require a token, and do some sessions run without the provider or gateway set on the **Connection** page? If both are true, an **OTLP headers helper script** has to be set first. The export settings themselves move to the Enterprise Admin Console's **Telemetry & updates** page, into **OTLP endpoint** and the other OTLP fields.